A site reliability engineer named Tomasz wants proof that his company's LLM gateway isn't interfering when Claude Code checks actions in auto mode. He planned to try it from a clean build container.

The test for auto mode's server-side checks belongs in an affected developer's usual shell, and it needs Claude Code v2.1.345 or later. Earlier versions can miss a gateway that changes tool-use IDs. Tomasz sits with a colleague who reported the problem and starts a session through the gateway:

```bash
claude --permission-mode auto
```

Before typing the first prompt, he opens `/status` and notes the value in the **Auto mode server** row. Next he asks Claude to run a shell command. Once the reply arrives, he reads the same row a second time. The pair of values, before and after, tells him what to check next.